**Do I have to start my MCP server in another terminal before my Python client connects to it?**

Not when you give the Python MCP SDK's `Client` a `StdioServerParameters` object, which describes the command that starts the server. `Client` then launches that command itself. The Model Context Protocol client tutorial (docs version 2026-07-28, Python MCP SDK 2.4.0 or higher) connects this way:

```python
async def connect_to_server(self, server_command: list[str]):
    server_params = StdioServerParameters(command=server_command[0], args=server_command[1:])

    self.client = await self.exit_stack.enter_async_context(
        Client(
            server_params,
            mode="auto",
            client_info=Implementation(name="mcp-client-python", version="1.0.0"),
        )
    )
```

The first item of `server_command` is the command and the remaining items are its arguments. The server runs as a subprocess and talks over stdio. `self.exit_stack` is an `AsyncExitStack`, which keeps the connection open after the method returns.